Agents doing more of the work is one thing, and work becoming repeatable, verifiable, controllable and scalable is another. A July 2026 claude.com article about Datadog calls the first mechanization and the second industrialization. At Datadog the change did not happen all at once. It came through a sequence in which Courier, BitsEvolve and Helix each revealed the bottleneck for the project after it, and that sequence led to Temper.